**How much ground do Anthropic's refusal-fallback example programs cover?**

*I'm scoping a design review for our C# backend on the Claude API, and I'd like to know which topics the official samples handle before I assign reading.*

They cover three topics:

1. Client-side middleware registration.
2. Fallback state.
3. The server-side `fallbacks` param.

Both the client-side and the server-side approach are therefore represented. The programs are runnable and live under `examples/` in the SDK's GitHub repository, which for C# is `https://github.com/anthropics/anthropic-sdk-csharp`. The Python, TypeScript, Java, Go, Ruby and PHP repositories ship refusal-fallback examples too. Rust is the exception: if a reviewer on your team works in Rust, that repository has an `examples/` directory but no refusal-fallback programs.